# Three ways code rewrites a Claude history, and what each one requires

Claude models with preserved thinking, including Claude Fable 5.1, Claude Opus 5.5 and Claude Haiku 5.5, tie each thinking block (reasoning from an earlier turn) to the `system`, `tools` and messages before it. A change there fails the prefix check, and the request can get a 400 error. Rewrites in real code fall into three kinds.

**Deliberate removal.** Suppose a web page fetched at turn 4 of a 10-turn conversation contained injected text. Taking it out means also taking out every thinking block after the first place it appears, through turn 10. Claude then works without that reasoning. Secrets and personal data are handled the same way. On the way in, a file the user wouldn't expect Claude to trust goes only in a `tool_result` block.

**A temporary rewrite that outlives its purpose.** A router may omit `role: "system"` messages and adjust the top-level system prompt and tools for a model that rejects such messages, as Claude Opus 4.7 does. The first request back on a model that accepts them has to carry the full stored history with the original system prompt and tools, or it can fail the prefix check with a 400 error.

**Accidental edits.** Any other code that alters `system`, `tools` or an earlier message between requests needs fixing, and an agent can search for it. With Claude Code, run `claude update` first, then enter this prompt in the repository that builds the requests:

```text
/claude-api preserved-thinking-migration
```

A different agent can be given the guidance on changing tools or instructions without failing the prefix check and asked to fix every such place.